**Connector permissions on Claude Enterprise custom roles**

Connector permissions control which connectors a Claude Enterprise custom role can use and which tools on those connectors are available to it. They are set on the Connectors tab, next to Permissions, after opening or creating a role under Organization settings > Roles. Configuring them is optional. They only cover connectors that an Owner or Primary Owner has already added and connected with admin credentials, and role grants can narrow within the organization-wide tool policy but can't widen past it.